An advisor that knows its remaining-token budget shapes its output toward that limit. In Claude Platform's beta Messages API, the budget is sent to the advisor only if the tool definition includes an output cap. Otherwise no budget is passed, and the advisor runs under its model's default output cap. The setting that triggers the budget is the optional `max_tokens` field (minimum 1024) of the `advisor_20260301` tool. `MODEL_ID` below is a placeholder.

```json
{"type": "advisor_20260301", "name": "advisor", "model": "MODEL_ID", "max_tokens": 4096}
```